A robotics firm generates a weekly inventory of code that Claude can reach from Slack. The report is built from Get Bundle Repositories, and an engineer notices it lacks a repository under her personal GitHub account.

Reads in the Claude Tag API, which is in beta for Claude Enterprise organizations only, leave four kinds of Claude Tag Bundle access out. Access to a personal account's repositories is omitted, as is access through a GitHub Enterprise host that uses a port other than 443 or is set up twice. Both can be write access.

Also missing is access to a GitHub organization that was disconnected, or to a repository that the GitHub App stopped reaching. Either can work and be listed again if the connection or repository comes back. The inventory should state these gaps, and changes to such access belong in claude.ai.